**Q: Can I stop an out-of-range number, like 25 for an hour of the day, from reaching my MCP tool? I'm using Python.**

Yes. In the MCP Python SDK, you can give an input a minimum with `ge` and a maximum with `le`. Put both limits in the same Pydantic `Field` as the input's description. For an hour on a 24-hour clock, the limits are 0 and 23:

```python
from typing import Annotated
from pydantic import Field

@mcp.tool()
async def find_available_rooms(
    day: date,
    hour: Annotated[
        int,
        Field(ge=0, le=23, description="Start hour on a 24-hour clock (2 p.m. is 14)."),
    ],
    people: int = 1,
) -> dict[str, Any]:
    ...
```

This has two effects. Claude sees the limits in the tool definition it reads, and the SDK rejects any value outside them, so 25 is refused.